**Two plugins both read `not_available`. One went into our Claude Tag Bundle, the other was refused. Is that a bug?**

It's expected, because what matters is how the value got there. A plugin can show `not_available` merely because nobody chose a setting, and such a plugin can still be added. The value blocks an add when an administrator set it, in either of two places: on the plugin itself, or as the default of its marketplace when the plugin has no organization-wide setting.

In those cases Update Bundle Plugins returns `400` with `plugin_not_available`. Other failed conditions, such as content scanning or a group's installation setting, return that code as well, so check those too. The Claude Tag API is in beta for Claude Enterprise organizations.